Hana's notes say her team's Claude Code proxy worked well on a build from months ago. As the site reliability engineer on duty, she is about to stop the service and then fetch that build.

A self-hosted Agent Proxy can be rolled back only to a version that Anthropic still offers for download, and on a VM her order of work is backwards. She should download the version before she stops the proxy, or use one that is still on the VM.

Her colleague runs a second proxy in Kubernetes, where the timing differs: a pod downloads the proxy when it starts. The same limit applies there, so the version he returns to must be one that Anthropic still offers for download.